To stop sandboxing Claude's shell commands in the current Claude Code project, type `/sandbox`, go to the **Mode** tab, and choose **No sandbox**. You may not find that choice in the list. It can go missing if sandboxing was switched on through `~/.claude/settings.json`, the user settings file, while an administrator also has `allowManagedDomainsOnly` turned on. Both circumstances have to apply for this to be the cause.